PlaceCall requires confirmation before it dials. According to its listing in the Claude marketplace, the plugin, which phones US businesses with an AI caller, places no call until the user has confirmed that specific phone number and that specific brief for the call. The requirement applies to each call.